**Q: What is Claude for Financial Advisors?**

Claude for Financial Advisors is a suite that Anthropic released for people who work as financial advisors. It combines connectors, which link Claude to the custodians, portfolio platforms, CRMs and planning tools an advisor depends on, with workflow skills tailored to an advisor's daily work. Anthropic designed it to help with three kinds of tasks: research, preparation and documentation. Those are the tasks that, in Anthropic's description, occupy an advisor's time and keep them from client-facing work.